**When an author wants to pull an MCP proposal**

An author who no longer wants a Specification Enhancement Proposal (SEP) for the Model Context Protocol (MCP) to proceed can ask for it to be taken out of the process. The request has to come from the author. Recording the outcome is open to two people, the author and the SEP's sponsor, which is unusual because authors otherwise ask the sponsor for status changes. The status that they set is `withdrawn`.